**`singleProcessOOMKill` and `ulimit -v` with Claude Code self-hosted runners**

`singleProcessOOMKill` is a Kubernetes kubelet setting, and neither of its values separates Claude Code sessions that share one self-hosted runner's memory limit. A memory `ulimit` such as `ulimit -v` in your wrapper script doesn't cap a session's total memory either, because the kernel applies the value to each process separately. Separation comes from running each runner at `--capacity 1` under its own memory limit. Self-hosted environments, where runners execute cloud sessions inside your network, are in public beta on Team and Enterprise plans.